An administrator who approves access requests at a university computing center has to write one line of justification per permission. She has reached "patch on `sandboxes`" for `cma-dispatcher`, the process that gives each CMA session its own sandbox pod through Kubernetes Agent Sandbox, and she does not know what it edits.

The dispatcher uses `patch` on `sandboxes` to suspend and resume a sandbox. For example, at startup it suspends a sandbox whose worker has exited since the last recorded handoff, and a later handoff can resume it. The field it changes depends on the API version: `spec.operatingMode` (`Suspended` / `Running`) on `v1beta1`, and `spec.replicas` (`0` / `1`) on `v1alpha1`.

Both values of `-claim-mode`, `sandbox_claim` and `direct`, require the verb. On the direct path the Sandbox is also the session handle, so the same grant covers the `anthropic.com/last-active` annotation.